**Keeping Claude conversations in channels only**

A school district's technology coordinator wants staff to work with Claude in shared Slack channels, where colleagues can follow along and reuse the answers. So far she has relied on a pinned reminder asking people not to message Claude privately, and people keep forgetting.

Claude Tag, which puts Claude in Slack, has a setting for this. An Owner can turn off direct messages for the whole organization. If the coordinator doesn't hold the Owner role, she should ask someone who does.

The two surfaces also differ in identity. One-to-one DMs with `@Claude` from a member who has connected a Claude account run on that member's own claude.ai account with their personal connectors. In channels, Claude acts under service credentials of its own.